To tidy its logs, a travel-booking assistant on Claude Sonnet 5.6 fixes typos in customers' earlier messages, and sometimes drops one piece of Claude's reasoning from the middle of a long chat. Requests after those cleanups start getting rejected.

Both cleanups fail the prefix check, which the Claude API runs when thinking blocks (Claude's returned reasoning) go back to a model with preserved thinking, such as Claude Sonnet 5.6. The check fails when `system`, `tools`, or an earlier message changed after Claude produced a block. A second way to fail is to leave out or move a thinking block that sits between others. The typo fix is the first kind, and the dropped reasoning is the second. The team should send old messages unedited, keep thinking blocks in their original order, and place any correction in a new message at the end.